**I assumed extra JSON fields get ignored, but my plugins request to the Claude Tag API came back 400 with no code. Is it strict?**

For a plugins request, yes: an unknown field is invalid input. Other invalid inputs in a Claude Tag Bundle request include an added plugin entry that isn't a plugin ID and a repository entry that matches none of the accepted repository entry forms.

More generally, a `400` without `error.details.error_code` from the Claude Tag API (a beta for Claude Enterprise organizations) means one of two things. Either the input is invalid, or the operation doesn't apply to that channel, workspace, Bundle or organization. Read the error message and correct whatever it names.